**Experimental Server Card code by SDK language**

For a Python developer, experimental code exists that builds and serves MCP Server Cards, fetches and validates them on the client, and models the `ServerCard` shape with Pydantic; it is python-sdk#2951. A Go developer has an experimental reference implementation for the server side, which constructs cards and serves them; that one is go-sdk#1024. A Server Card is a static HTTP document describing a remote Model Context Protocol (MCP) server. Both pull requests are named in SEP-2127, created on 2026-01-21 and preserved in Final status as a historical record.